**Setting `default_config.enabled` to `false`**

`default_config.enabled` sits on the agent toolset in Claude Managed Agents (beta), and its recommended value is `false`. From there, you enable the tools the agent needs, which leaves it with the smallest tool set. The name varies by SDK language:

| Language | Name |
| --- | --- |
| Java, PHP | `defaultConfig.enabled` |
| C#, Go | `DefaultConfig.Enabled` |